**Do deliberately pre-warmed cache entries get a longer lifetime?**

No. An entry in the Claude API prompt cache written by a `max_tokens: 0` pre-warm request follows the same TTL (time to live) as any other entry. Writing it on purpose ahead of traffic buys no extra time.

With the default cache, that means a re-warm at least every 5 minutes if you want the entry to survive a stretch in which no real requests arrive. Real traffic changes the picture: when requests come in more often than every 5 minutes, they keep the cache warm by themselves, and an interval re-warm is only an extra write. For long idle gaps, either re-warm just under the TTL or move to the 1-hour TTL with `ttl: "1h"`.